**`Esc` and `Ctrl+C` for a self-paced `/loop`**

`Esc`, pressed on an empty prompt, stops a self-paced `/loop` in Claude Code while it waits for its next iteration. A self-paced loop is one started without an interval, where Claude chooses each delay. `Ctrl+C` also stops it while Claude is idle, except in a background session you've attached to. After either key stops the loop, Claude Code shows a `Pending wakeup cancelled` notice.